A contract review tool keeps a 100,000-token agreement cached on Claude Opus 5.5. A request reads all 100,000 tokens from that cache and is refused, so the tool retries on Claude Opus 4.8, where the prompt has the same token count. The developer wants a dollar figure before changing his retry code.

Fallback credit, a Claude Platform beta enabled with the header `fallback-credit-2026-07-01`, supplies a credit token with the refusal that the retry can redeem. Without the token, Claude Opus 4.8 bills those 100,000 tokens as 5-minute cache writes at $6.25 per million, which comes to $0.625. With the token, they are billed as cache reads at Claude Opus 4.8's $0.50 per million, which comes to $0.05. Prices are in USD.

These figures cover only the cached tokens; the rest of the retry is billed at usual prices. Cache read prices differ by model, so another fallback model needs its own calculation.